# Design note: a site access policy for Claude in Chrome

**Scope**

This note describes how a Team or Enterprise owner can shape which websites Claude reaches through Claude in Chrome, the browser extension that lets Claude read, click and navigate sites for users.

**Preparation**

Before switching on **Enable for your team**, the toggle that enables or disables the extension for the whole organization, read the Help Center article "Use Claude in Chrome safely". It explains the risks of browser-based AI, including the prompt injection classifiers, the safeguards in place and the risks that are left.

**The two lists**

The allowlist states where Claude is permitted to go. The blocklist states where Claude must never go, whatever other settings say. Claude already has default blocked categories, and the blocklist is extra protection beyond them.

**Starting position**

Begin narrow. The recommended approach is a more restrictive allowlist at first, for the security of the organization's data, followed by wider access over time as the organization grows comfortable with how the extension behaves. In practice, the first allowlist might name only the sites behind the tasks users most want help with, and later entries are added as experience builds.

**What the lists do not do**

The lists govern the URLs Claude can navigate to and act on. In the browser built into the Claude Desktop app for Claude Cowork, a user who types a blocked URL by hand still sees the page. It carries the banner "This site is blocked by your organization's policy", and Claude's tools are disabled there.